`metadata.user_id` is a free-text field on Claude API requests. For a platform that hasn't created user profiles (the Claude Platform records that each represent one end customer), it is the most that separates one end customer's requests from another's, because all of them arrive under the developer's organization. Anthropic runs automated safety classifiers over API traffic, so in this setup a single end customer can trigger an enforcement action that covers the entire organization.